**Q: I run endpoint management and I'm dreading another rollout. Do Claude's inference hooks need an agent or browser extension pushed to every laptop?**

No. The inference hooks check takes place inside Claude's infrastructure, not on the employee's device, so it doesn't depend on anything being installed on employees' machines.

The piece your organization provides is a server. With inference hooks turned on for a Claude Enterprise organization, Claude sends every prompt to that server before generating a response and waits for it to answer allow or deny based on your policy. A single setup covers the whole organization, across Claude, Claude Code, Cowork, and more.